**Every Monday someone on my team has to remember to start our report-writing agent. We forgot twice this month. Can Claude Managed Agents start it without us?**

Yes, with a scheduled deployment. This Claude Managed Agents feature runs an agent on a cron schedule, which is a recurring timetable such as "every Monday morning." The agent then starts sessions by itself at those times.

For your weekly report, you would set the report-writing agent's schedule to Mondays. Nobody on the team has to create the session by hand, and your application does not have to trigger it, because the schedule on the deployment does.